Four days after moving his personal Claude account into his employer's Team organization, a field technician named Rashid checks his balance and sees no money back. He had bought Claude Pro on his Android phone and wonders whether something went wrong.

The timing is normal for a Pro, Max, or Ultra subscription bought through the Google Play Store. As part of migrating the account to a Team or Enterprise organization, Anthropic asks Google Play to cancel the subscription and to refund the unused time. Those refunds usually take one to two weeks, so day four is early.

Rashid still has one thing to do. Since the cancellation is a request to Google Play, he should check Google Play himself and see whether his Claude plan is still active. If it is, he cancels it there.